Auditing a linked Google Cloud project, an engineer at a marketing-copy platform finds data sharing switched on for one Claude model at the US multi-region endpoint. The platform serves ad agencies and is about to enable Enterprise Frontier Safeguards (EFS), the beta feature (Preview on Google Cloud) that stores retained prompts and responses in its own bucket.

Google's data retention and data sharing settings must be off, or Anthropic can retain the project's requests outside that bucket. This call turns both off for one model:

```bash
curl "https://HOST/v1beta1/projects/PROJECT_ID/locations/LOCATION/publishers/anthropic/models/MODEL:setPublisherModelConfig" \
  -H "Authorization: Bearer $(gcloud auth print-access-token)" \
  -H "content-type: application/json" \
  -d '{
    "publisherModelConfig": {
      "claudeFeatureConfig": {"advancedAiEnabled": false},
      "dataSharingEnabledProvider": "MODEL_PROVIDER_UNSPECIFIED"
    },
    "updateMask": "claudeFeatureConfig.advancedAiEnabled,dataSharingEnabledProvider"
  }'
```

Here `HOST` is `aiplatform.us.rep.googleapis.com` and `LOCATION` is `us`. The engineer repeats the call for each project, model, and endpoint where either setting is on, using that endpoint's values. Cyber Verification Program users ask their account team first.